A site reliability engineer reviewing an older Python service finds a broad `except Exception` around its agent calls, with a comment saying nothing narrower caught the failures that Claude Code itself reported. He wonders whether the workaround is still needed.

The answer depends on the installed version of the Python Claude Agent SDK. An error-result exit happens when the Claude Code CLI reports an error result and then exits. Before `claude-agent-sdk` 0.2.140, the Python SDK raised these exits as a plain `Exception` rather than a `ResultError`, which explains the comment.

On 0.2.140 or later, he can catch `ResultError`, whose `data` attribute carries the full error result. It subclasses `ProcessError`, so an `except ResultError` clause belongs ahead of `except ProcessError`. On an earlier version, these exits still arrive as a plain `Exception`.